**Readiness checklist: has a startup finished the Launch stage?**

Anthropic's Founder's Playbook, a guide to building an AI-native startup, sets an exit condition for the Launch stage that has three elements. A founder can test each one with the questions below.

**1. Growth is repeatable and channel-driven.**
- Beyond retaining users, is the company acquiring them predictably through specific channels?
- Are the unit economics understood? The founder should know and be able to defend three numbers: CAC (customer acquisition cost), LTV (lifetime value) and payback period.

**2. The product can handle production workloads.**
- Is the infrastructure hardened?
- Are security and compliance in order?
- Does reliability hold under real production conditions, and not just under the conditions that were tested?

**3. Operations run without founder bottlenecks.**
- Do processes exist, and is automation in place?
- Has the founder stopped personally handling support, triage, sprint planning and reporting?

**A caution about new markets.** New markets and funding opportunities look like growth opportunities during this stage, but the playbook lists premature expansion among its Launch failure modes. Early traction is real, yet it is specific to the early audience. A market that differs meaningfully from the original one brings user behaviors, compliance requirements, payment infrastructure and baseline expectations that the product was not designed around. The guide names two consequences. With too many new variables, the company loses the ability to read its own data clearly. It also risks neglecting its original users while it pursues an audience that is still unproven.